A sales enablement manager is coaching reps through the middle of a deal: the first conversation about a prospect's needs, the product walkthrough, and the email sent afterward. She wants tone guidance for each step. The Brand Voice plugin for Claude Cowork, from Tribe AI, covers all three in its Tone-by-Context Matrix, which sets formality, energy and technical depth per content type. Discovery calls are Medium formality, Medium-High energy and Medium technical depth, with the principle "Ask more than tell". Demos and presentations are Medium-High formality, High energy and High technical depth, with the principle "Show, don't just describe". Follow-up emails are Medium formality, Medium energy and Low-Medium technical depth, with the principle "Add new value each touch". Of these three, the demo carries the most technical detail and the follow-up the least.